`classifierContext` does not reach the API's own auto mode check. Version 0.3.347 of the Claude Agent SDK for TypeScript updated the description of `classifierContext` to say so, and it gave the consequence for apps: words that a person typed should be sent as a user message. The release listed this item as an update to the description.